**Q: What does a brand-new TASKS.md look like in the productivity plugin?**

The task-management skill in Anthropic's productivity plugin (repository anthropics/knowledge-work-plugins) gives this template:

```markdown
# Tasks

## Active

## Waiting On

## Someday

## Done
```

It consists of a top-level `# Tasks` heading and four sections in this order: Active, Waiting On, Someday and Done. The skill tells Claude to use this exact template whenever it creates a new `TASKS.md`, and to leave out example tasks, so all four sections start empty. Claude creates the file this way when no `TASKS.md` exists yet in the current working directory.